`attributionProject` in Claude Code takes its value from the address of the claude.ai Project under which usage should be reported. For an address of the form `https://claude.ai/project/<uuid>`, the value is the UUID. Adding it to `~/.claude/settings.json` makes it the default for one's own sessions:

```json
{
  "attributionProject": "4b1d7e2a-9c3f-4e8a-b6d1-2f5a7c9e0b13"
}
```

When the part after `/project/` is an ID starting with `chan_`, the value is that ID, stopping at any question mark. This second form requires Claude Code v2.1.318 or later.